**What is inside `docs/file1.md`?**

Nobody can tell from the path, and `docs/file2.md` or `doc2.md` reveal just as little. Compare `reference/finance.md` and `reference/sales.md`, which each announce a domain, or `form_validation_rules.md`, which announces its subject. An Agent Skill, the set of instructions and files that Claude explores when a task calls for it, should follow the second style. The two rules are to name files descriptively and to organize for discovery, arranging directories by domain or feature.